**How to search Claude model × effort with a staircase walk**

Use this procedure when an eval scores your Claude-powered app and the goal is lower cost at equal or better quality. Effort is the Claude API setting whose notches run from low to high.

1. **Treat model and effort as one surface.** The cheapest configuration is frequently a stronger model at lower effort. The stronger model tends to spend fewer tokens on the same task, so it can win on cost as well as score. That tendency is a measured direction, with no fixed magnitude.
2. **Avoid the two obvious procedures.** Fixing the model at default effort and then tuning effort cannot see that configuration. A full factorial grid does find it, but only by paying for every cell, and most of those cells lie in the expensive corner.
3. **Lay out the grid.** Rows are model tiers ordered by capability. Columns are effort notches from low to high. Each cell is one model at one effort.
4. **Pre-register a quality floor.** This is the minimum acceptable score, fixed in advance. Cells that clear it form an upper-right region, and the cheapest acceptable cell sits near that region's lower-left boundary.
5. **Walk from the top-left corner.** A monotone walk traces the boundary in roughly (tiers + effort notches) cells, against (tiers × effort notches) for the full grid. The cells it skips are the expensive corner.

The stronger-model, lower-effort pattern was measured at list prices on ordinary-sized tasks, and it depends on the benchmark. The walk is how you verify it on your own eval instead of assuming it.